Olu maintains an open-source library and wants a CI step where Claude splits a code review among several helpers that run in parallel. He was about to add a `sleep` after the command so the helpers would have time to finish.

The `sleep` is unnecessary. With `claude -p`, the non-interactive mode of Claude Code, the run itself stays open for background subagents and workflows that Claude started. It waits until each one finishes or until the cap on background work ends the wait.

The cap is 10 minutes after Claude's most recent turn by default. Helpers still working at that point are stopped and their partial results are discarded. If Olu's reviews need longer, he can set `CLAUDE_CODE_PRINT_BG_WAIT_CEILING_MS` to a larger number of milliseconds, or to `0` for no cap.